**Q: My MCP tool takes a config object with a region field inside it, plus a list of zones. I'd love both exposed as headers for routing. Can I tag them?**

Neither can be tagged. `x-mcp-header` marks a tool property whose value the client sends as an `Mcp-Param-{Name}` header over Streamable HTTP, and MCP SEP-2243 (created 2026-02-04) restricts where it may appear. A server MUST reject a tool definition that puts it on a property with `"type": "array"`, `"type": "object"` or `"type": "null"`, or on a nested property inside an object. The zone list is an array, and the region field is nested, so both fail, as would tagging the config object itself. SEP-2243 is preserved as accepted; check the current MCP specification for changes since.